A law librarian who supports the school's clinics gets a visit from a student holding a draft memo. The part that should state the law contains only a bracketed note, and the student asks where to begin.

The draft came from the `memo` skill in Anthropic's legal-clinic plugin (anthropics/claude-for-legal), which treats the Rule part of IRAC (Issue, Rule, Application, Conclusion) as "a research gap, not a conclusion." The block states what the student must find and where to start. The skill's example reads:

```
[RESEARCH NEEDED: [State] habitability doctrine — warranty of habitability
elements, what conditions qualify, remedies available including rent offset.
Start with: [State] landlord-tenant statute, then case law on heater/heat
specifically. See /research-start for a roadmap.]
```

In that example the student reads the state statute first, then the case law, and can run `/research-start` for a roadmap.